"within noise" is a label that a custom hillclimb results page places right beside the score it qualifies; the score's interval can serve in the same position. The page is an HTML addition to `report.html` for an eval hillclimb, in which a Claude app is changed and re-scored over several rounds. Visual emphasis is rationed as well: colour and bold type go only to changes that clear noise, and the rest are left plain.